Hidden thinking still has its full size when a Claude model keeps the thinking block in the context. The block counts at the length of the complete reasoning, even if its `thinking` text is empty. An example on Claude Opus 5.5 shows the scale: the first request had 64 input tokens and 505 output tokens, and hidden thinking made up 163 of that output. The request that followed had 583 input tokens.